"Ask me before you go online," reads a sentence in the system prompt of an interior-design studio's mood-board agent. The designers like to steer which references get pulled in, and the developer would rather enforce that check in the platform than depend on a written instruction.

Claude Managed Agents has a feature for this: permission policies, which can require approval before an agent searches the web or fetches a page. The tools in question are `web_search`, for searching, and `web_fetch`, for reading pages. On a self-hosted Claude Managed Agents server both are off by default, so the operator must turn them on first.

Server-wide domain settings answer a different need. `web_tools.allowed_domains` and `web_tools.blocked_domains` limit which sites agents can read, whereas a permission policy puts an approval step in front of a search or fetch.